**EndConversation is exempt from permission controls in Claude Code**

EndConversation, the Claude Code tool that ends a session, never prompts for permission, and PreToolUse hooks don't run for it. While any other tool remains, you can't block it: deny and ask rules naming `EndConversation` have no effect, and neither `--disallowedTools` nor a `--tools` list removes it. The exemption is deliberate. The tool only ends the conversation and never reads or modifies files or data, and a safeguard of this kind holds only if the session it applies to can't turn it off.